Diego is wiring a restaurant booking tool to a client and has sketched his own message format, something like `{ "action": "book", "args": [] }`. He wonders whether a standards-following server on the other end would accept it.

It would not conform to the Model Context Protocol (MCP). All messages between MCP clients and servers MUST follow JSON-RPC 2.0. In specification version 2026-07-28, the message that starts an operation is a request, and it travels from the client to the server. Its shape, in TypeScript notation, is:

```typescript
{
  jsonrpc: "2.0";
  id: string | number;
  method: string;
  params?: {
    [key: string]: unknown;
  };
}
```

Diego's `action` becomes the `method` string, and his arguments move into the optional `params` object under string keys. He also adds `jsonrpc: "2.0"` and an `id`, which must be a string or an integer and never `null`.